**`spring.ai.mcp.server.protocol=STREAMABLE`**

`spring.ai.mcp.server.protocol` is a Spring AI property that, when set to `STREAMABLE`, serves a Java Model Context Protocol (MCP) server built with the WebFlux starter over Streamable HTTP.

```properties
spring.ai.mcp.server.protocol=STREAMABLE
```

It applies to the `starter-webflux-server` example, an HTTP-based MCP server in the spring-projects/spring-ai-examples repository. The STDIO weather server is launched with a different property, `spring.ai.mcp.server.stdio=true`.